**Claude Code's permissions system**

The permissions system is one of Claude Code's built-in security features. It applies permission rules to tool calls, and those rules decide among three outcomes: the call runs, the call is blocked, or the call asks for approval first. Administrators can also set rules in managed settings. One limitation applies to rules for the Bash tool, since a Bash rule misses some command forms.